**Q: Where in Anthropic's Python client do the Claude Tag Slack calls live? I need one channel and one workspace.**

They sit under `client.beta.organization.claude_tag`. Put your Enterprise Admin API key in `ANTHROPIC_API_KEY`, then pass the Claude Tag IDs (`slch_` for a channel, `slws_` for a workspace):

```python
client = anthropic.Anthropic()

channel = client.beta.organization.claude_tag.slack_channels.retrieve(
    "slch_011CZkZmRt4vNq8sHbYw2KdX"
)
print(channel.settings.enabled)

workspace = client.beta.organization.claude_tag.slack_workspaces.retrieve(
    "slws_011CZkZnWa7xPc3uJfZe5LgT"
)
print(workspace.settings.instructions)
```

The channel read returns stored values, so inherited settings are `null` in the JSON. Get those IDs by filtering the list endpoints with Slack's own IDs. The Claude Tag API is a beta, with header `experimental-claude-tag-2026-10-21`, and only Claude Enterprise organizations can use it.